**Q: Nobody has verified the customer locations yet, though the parts quite possibly shipped. My understanding is that the claude-for-manufacturing NCR still prepares a customer notice in that situation. Is that so?**

Yes, a conditional one. The plugin's nonconformance report (NCR) contract holds that unchecked is not "no escape." In your situation the flags look like this:

```yaml
escape_occurred: false
escape_possible: true
escape_detected_at: null
```

`escape_occurred` stays false because nothing places parts at a customer yet. The NCR carries the named shipment check and a notification draft that says it goes only if that check finds parts shipped. The contract's reason: "Silence on a plausible escape is how a contractual clock runs out unnoticed."